Anthropic's Claude Cowork product guide makes the case that gathering context takes up much of a knowledge worker's day. It gives three illustrations. A weekly update takes ninety minutes, and eighty of those minutes are spent finding things. Meeting prep means opening the invite, the last three docs the attendees touched, and whichever Slack channel the project lives in. Catching up after a day off becomes a half-day project of its own. The guide's point is that none of this is the work a person was hired to do, yet it is where the day goes.